**Can I change the values in a visual that Claude builds?**

*Static pictures don't teach me much. I want to move something and watch the result. Possible?*

Yes. The visuals that Claude builds inline in a chat answer can include controls that you manipulate, such as sliders and things to drag. One example: a student asked why a planet speeds up near the sun and can't go fast the whole time. Claude built three linked views of the same mechanism, all tied to one slider. Dragging the slider ran the speed-distance trade-off in all three views at once, and an energy bar pinned the total, so the student could see speed and distance trade against each other.